**Decision guide: one machine at a time, or the whole fleet?**

An agency that wants Claude Desktop to use Claude for Government has to change the app's default, since a new install connects to claude.ai. Every device needs the bootstrap address, the setting that tells the app where Claude for Government is. There are two ways to put it there.

**Configure a single machine when:**

- you want to confirm that the app works on a representative device before a wider rollout, or
- you are setting up only a small group of devices.

An administrator installs Claude Desktop on each device and types the bootstrap address into the app's built-in configuration window. The trade-off is that the person using a device set up this way can still sign in to claude.ai.

**Deploy to your fleet when:**

- this is the production rollout, and
- end users should not need administrator rights to install the app.

A device management system, such as Intune, Configuration Manager or Jamf, installs Claude Desktop with elevated rights and pushes the bootstrap address as a configuration profile. On these managed devices, the profile also hides the claude.ai sign-in option.

| Question | Single machine | Fleet |
|---|---|---|
| Who installs the app? | An administrator, device by device | The device management system |
| How does the address arrive? | Entered in the configuration window | Pushed as a configuration profile |
| Is claude.ai sign-in offered? | Yes | No, the profile hides it |

Whichever route you take, deploy Claude Desktop 3.1623.4 or later, and use devices that meet the app's system requirements.